**A folded subagent's eval**

The single-agent-loop-kit, Anthropic's starter kit for moving a multi-agent system toward one agent loop, says what happens to a subagent's own eval when that subagent is folded into a skill and tools in the main agent. If the subagent had its own eval, the eval is pointed at the main agent and kept next to the skill. It is now the skill's eval, and the owning team keeps running it.